**Briefing: the Pi Security plugin in the Claude marketplace**

Pi Security has a plugin listing in the Claude marketplace on claude.com. The listing labels it an "Agentic product security platform" and carries an "Add to Claude" link.

*The listing's claim.* According to the listing, integrating Pi Security with Claude strengthens the workflows a team already has and opens up new ones. It credits this to Pi Security's "industry-leading context engine," a phrase that is the listing's own description of the product.

*Scope.* The plugin supplies 21 tools. They span design reviews, findings, gatekeeper issues and pull requests, a knowledge base, remediation plans, playbooks, report upload and threat models. Twenty of the names begin with the prefix `pi_`. The single exception is `whoami`.

*The smaller groups.* Design reviews, findings, gatekeeper items, remediation plans and threat models account for 16 of the tools. The other five cover the knowledge base, playbooks and report upload, plus the unprefixed tool:

- `pi_knowledgebase_query` is the knowledge base tool.
- `pi_playbook_comment_create` is one of two playbook tools.
- `pi_playbook_task_query` is the other playbook tool.
- `pi_report_markdown_upload` is the report upload tool.
- `whoami` completes the set.

Two of these five names end in `_query`, and they are the only two among the plugin's 21 tools that do. Likewise, `pi_report_markdown_upload` is the only name that ends in `_upload`.